# Decision guide: will Claude Code cloud sessions work with your git host?

Claude Code cloud sessions run on cloud infrastructure, either in an Anthropic-hosted environment (the default) or in your organization's self-hosted environment when routed there. They are offered on Pro, Max, Ultra, and Team plans, and to Enterprise users with a seat that includes Claude Code. What a session can do with your code depends on where the repository lives.

| Repository location | What to expect |
| - | - |
| GitHub | This meets the requirement for cloning in Anthropic-hosted environments and for creating pull requests. |
| Self-hosted GitHub Enterprise Server | The instance is supported for Team and Enterprise plans. |
| GitLab, Bitbucket, or another non-GitHub host | The repository can be sent as a local bundle, but results can't be pushed back to that remote. |
| Another git host, with a self-hosted environment | The requirements for starting a session with `--environment` apply. |

**Choose GitHub if you need pull requests.** Pull request creation from a cloud session requires GitHub, and so does cloning a repository in an Anthropic-hosted environment.

**Check your plan if your company runs its own GitHub.** Support for GitHub Enterprise Server instances is tied to Team and Enterprise plans.

**Use a bundle if a one-way trip is enough.** Setting `CCR_FORCE_BUNDLE=1` sends your local repository to the cloud session as a bundle. Claude can work with that code, but the session has no way to push to the GitLab, Bitbucket, or other remote it came from.

**Read the `--environment` requirements if you self-host.** An organization that runs cloud sessions in its own environment and keeps code on a non-GitHub host should confirm those requirements before starting a session.